Reviewers at a subtitling company can veto text before an agent keys it into the caption editor. Expecting each veto to end the job, the developer drafted a wrapper that restarts the session and writes an explanation for Claude.

Neither piece is needed. The agent uses the computer toolset, in beta in the Claude Python and TypeScript SDKs, and the veto comes from its `confirm` callable, the approval function passed to the desktop driver. When `confirm` returns false, the refused call gets an error result and the run continues. For a refused `type` call, the result Claude reads is:

```
The user did not grant permission to run 'type'. Do not retry it unless the user asks you to.
```

The developer can delete the restart logic and have `confirm` return the reviewer's decision as a boolean: `True` or `False` in Python, `true` or `false` in TypeScript.